Paused tool calls in Claude Managed Agents (beta) have no timeout: a session held for approval waits indefinitely. An unattended session therefore needs a client that either answers paused calls or interrupts the session. Sessions with async tools differ in one respect, since a call awaiting approval does not halt the agent's other work. Review every paused call before allowing it. A client that approves everything without showing calls to a person gives the same result as the `always_allow` policy.